Greeting-card verses from a print shop's generator used to feel repetitive, so the developer began adjusting the sampling parameters in each call to Claude Opus 4.5. Now the shop owner wants the verses to carry a mark of AI generation, and the developer is hunting for the combination of values that keeps it.

The fix is removal rather than tuning. When output needs to carry Anthropic's text watermark, leave `temperature`, `top_p`, and `top_k` out of the request entirely. This holds for Claude Opus 4.5 and equally for Claude Opus 4.6, Claude Sonnet 4.6, Claude Sonnet 4.5, Claude Haiku 4.5, and Claude Opus 3 (model access on request). On these models, setting any of the three to a non-default value means the output might not carry the watermark. The developer deletes all three keys from the code that builds the request and changes nothing else.